**Some sandbox traffic is missing from the proxy log**

Tomás, a network engineer, pointed Claude Code's sandbox at his own local proxy with `sandbox.network.httpProxyPort`. HTTP requests appear in his log, yet connections made over SOCKS don't.

The HTTP port setting leaves SOCKS traffic alone: sandboxed commands can still use the proxy built into Claude Code for it. If his proxy should carry SOCKS traffic as well, Tomás also sets `sandbox.network.socksProxyPort`:

```json
{
  "sandbox": {
    "network": {
      "httpProxyPort": 8080,
      "socksProxyPort": 8081
    }
  }
}
```

Both values are local TCP ports. His proxy takes over filtering for whatever is sent to it, and Claude Code stops applying its domain lists and network prompts to that traffic.

His office network also requires outbound connections to go through a corporate proxy. Tomás handles that by configuring his own proxy to forward to the corporate one.